The `prefix_mismatch_behavior` setting selects between two outcomes in the Claude API. It applies on models with preserved thinking when a request fails the prefix check, which happens if `system`, `tools` or an earlier message changed ahead of a thinking block. One outcome is a 400 error for the request. In the other, the API drops the thinking blocks that failed. The second outcome isn't free of downsides, because dropping thinking has a cost.